Devon maintains deployment scripts in PowerShell and wants Claude to rewrite and clean up files in the project folder without asking each time. Devon has only seen Bash commands like `rm` and `cp` listed as exempt from prompts and expects to keep clicking approve.

With Claude Code's PowerShell tool enabled, the `acceptEdits` permission mode also auto-approves four cmdlets on in-scope paths: `Set-Content`, `Add-Content`, `Clear-Content`, and `Remove-Item`. Their common aliases are covered too.

In scope means inside the working directory or `additionalDirectories`, exactly as for file edits, and the protected-path rules carry over unchanged. Deletion gets extra scrutiny, because `Remove-Item` goes through a check of its own. To use the mode, Devon starts the session this way:

```bash
claude --permission-mode acceptEdits
```